**Our Owner just switched on some security check for skills and plugins, and I use Claude all day for drafting. Should I expect the answers to feel different now, maybe more cautious?**

You shouldn't. The setting is called Skill and plugin security scanning, and it's available on Enterprise plans in Claude, Claude Cowork, and Enterprise plugin marketplaces. Scanning runs outside your normal Claude session, so it doesn't change how Claude responds to you.

What it can affect is a skill or plugin that someone uploads or edits. A pass result installs normally, a warn result adds a caution banner that you acknowledge before continuing, and a fail result blocks the item unless someone with the right permission allows it. Skills and plugins that were in your organization before scanning was turned on keep working.